Which level applies when a Messages API request says nothing about how many tokens to spend? The model's default does. For Claude Sonnet 4.6 that default is `high`, and the same holds for Claude Sonnet 5 (Claude API and Claude Code) and Claude Sonnet 5.5 (Claude API). On Claude Sonnet 4.6, relying on the default can bring latency you did not plan for, and the recommended level is `medium`. To get it, name the level yourself in the effort parameter, `output_config.effort`.